A dog-walking marketplace is moving its data warehouse over a long weekend. The developer's plan says: stop Claude event recording on Friday, restart on Tuesday, then backfill the missing days.

The backfill step can't work. In a standalone Claude Console organization (one with no parent organization) without Enterprise Frontier Safeguards, an organization admin can turn off the **Compliance API** toggle, so the Friday step is possible for this company. However, activity that isn't recorded while the Compliance API is off can't be recovered later, which makes the gap permanent.

The safer plan pauses the warehouse import and leaves the toggle on. The Activity Feed, the Compliance API's record of who did what and when, retains 6 years of organization activity, so the weekend's events are still there when the importer restarts on Tuesday.